# Code review: a Python usage summary for Managed Agents sessions

This function summarizes a Claude Managed Agents (beta) session, already parsed from JSON into a dictionary.

```python
def summarize(session):
    usage = session["usage"]
    return {
        "dollars": float(usage["list_cost"]["amount"]),
        "all_input": usage["input_tokens"],
        "priced_seconds": session["stats"]["active_seconds"],
        "fetched_pages": usage["server_tool_use"]["web_fetch_requests"],
    }
```

**`dollars` is 100 times too large.** `list_cost` expresses cumulative consumption at public list rates as whole cents in a string, with a currency code. An amount of `"187"` in `USD` means $1.87.

**`all_input` is mislabeled.** `input_tokens` covers only uncached input over the session's model calls. Prompt cache reads are in `cache_read_input_tokens`, and cache-creation tokens are in `cache_creation`, divided into `ephemeral_5m_input_tokens` and `ephemeral_1h_input_tokens`. The total output, `output_tokens`, is missing.

**`priced_seconds` reads the wrong object.** The value in `stats` adds up each thread's own active time. Runtime cost is priced on `usage.active_seconds`, the time when at least one thread was running, with concurrent overlap counted once.

**`fetched_pages` will read `0`.** Web fetch requests are unmetered and have no per-request charge. Web search requests are the ones priced into list cost per request.

```python
def summarize(session):
    usage = session["usage"]
    return {
        "list_cost_cents": int(usage["list_cost"]["amount"]),
        "currency": usage["list_cost"]["currency"],
        "uncached_input": usage["input_tokens"],
        "cache_reads": usage["cache_read_input_tokens"],
        "cache_creation": usage["cache_creation"],
        "output": usage["output_tokens"],
        "priced_seconds": usage["active_seconds"],
        "web_searches": usage["server_tool_use"]["web_search_requests"],
    }
```